**Worked example: adding five hours in Gusto with the payroll-prep skill**

The payroll-prep skill, part of Anthropic's small-business plugin in the anthropics/knowledge-work-plugins repository, prepares a payroll run for an owner's approval. Suppose Gusto is connected and the owner says, "give Maria five more hours."

1. The skill directs Claude to read the payroll with Gusto's `get_payroll` tool, which shows Maria at 40 hours.
2. Claude computes her new total, 45. Values sent to `update_payroll` replace what is there instead of adding to it, so the skill forbids sending a delta, meaning only the five-hour difference.
3. Both numbers go in front of the owner first, as "40 → 45".
4. Once the owner has explicitly approved the run, Claude sends the total through `update_payroll`.

Now suppose one of Maria's shifts has a clock-in and no clock-out. Claude is told never to guess a punch, a pay rate or a classification, so the hours are reported as unknown, with Maria's name and the date. Even when the fix looks obvious, the skill rules out correcting it silently, since the owner may know something Claude does not. If the owner then states the clock-out time, it can be written with `record_time`, but that tool carries only times the owner gave, and only after the owner has seen the entry.

The example ends with a staged run, which is a run prepared but not submitted. The skill never calls `run_payroll`, and the owner is the one who submits. The same rule applies when QuickBooks Payroll is the connected system, because a connected payroll system is not permission to run payroll.